`Anthropic::Model::CLAUDE_OPUS_5_6` is the enum constant for the `claude-opus-5-6` model in the Anthropic Ruby SDK. Passing it as `model:` preserves the tagged type information that the SDK attaches to enum constants. It isn't mandatory: enum parameters have a "relaxed" type, which accepts a constant or its literal value, so `:"claude-opus-5-6"` is permitted too.

```ruby
anthropic = Anthropic::Client.new
anthropic.messages.create(
  max_tokens: 1024,
  messages: [{role: "user", content: "Explain recursion briefly."}],
  model: Anthropic::Model::CLAUDE_OPUS_5_6
)
```